# Lesson: writing a trace query for compaction token usage on the Claude API

The Claude API emits OpenTelemetry spans to destinations, which are OTLP/HTTP endpoints that you register. Suppose you want a chart of the tokens that compactions use, grouped by model. Three properties of the export decide how to write and read the query.

**Pick the right span.** A compaction appears as an `anthropic.compaction` span with `anthropic.model_request` spans under it. Take the model and token usage from those `anthropic.model_request` spans. A query from the beta period that reads these values from `anthropic.compaction` spans should be migrated to them.

**Remove duplicates before summing.** The API delivers at least once, so your platform may hold two copies of a span. Keep one row for each pair of trace ID and span ID.

The query in outline:

1. Select spans where `service.name` is `claude-platform`.
2. Keep `anthropic.model_request` spans that sit under an `anthropic.compaction` span.
3. Deduplicate on trace ID and span ID.
4. Sum token usage by model.

**Allow for gaps.** Export is best effort. A span can be lost before delivery, and the API can't resend a lost span, so a total can be lower than actual use.

A flat stretch in the chart may also mark a period when the destination was disabled. The API does this after a `3xx` redirect from the endpoint or after 24 hours in which all deliveries fail. It drops spans during that period and doesn't send them once the destination is enabled again. Check the **Delivery** column in the Claude Console, where **Disabled** means that no spans are received and hovering shows why.